Nadia is assigning reading to three colleagues: a newcomer who has never touched Zoom's library, one who knows the basics, and a veteran shipping a bot to production.

The zoom-meeting-sdk-windows skill, in the partner-built Zoom plugin of Anthropic's knowledge-work-plugins repository, sets out a learning path by skill level for the Zoom Meeting SDK for Windows. All three levels open with the SDK Architecture Pattern document.

After that the routes split. The beginner follows the Authentication Pattern to join a first meeting and consults Common Issues when problems appear. The intermediate developer learns Raw Video Capture for media processing and keeps Interface Methods as a reference. The advanced developer, building production bots, masters the Windows Message Loop guide to understand async callback flow and reads the SDK headers directly using the universal pattern.